**Data retention page: choosing an EFS bucket**

The Data retention page in the Claude Console is where a workspace gets its customer-owned Google Cloud Storage bucket under Enterprise Frontier Safeguards (EFS, beta). Once the bucket has passed **Test setup**, open the page for the workspace, select the **Enterprise Frontier Safeguards** card, choose the bucket under **Sealed Safety Data storage**, and save. Should Anthropic refuse the bucket at that save, contact your Anthropic account team before you connect another bucket.